**How long does the full end-to-end eval in the Claude Cookbook RAG notebook take, and can I see results before it finishes?**

Expect several minutes. The end-to-end evaluation in the Retrieval Augmented Generation (RAG) guide, published July 2, 2024, covers 100 questions, and the recorded run took roughly 5 to 6 seconds per question with Claude 3 Haiku generating answers and Claude 3.5 Sonnet judging them. Running accuracy prints along the way:

```
Processed 40/100 questions. Current Accuracy: 0.6750
```

A full run may hit rate limits depending on your usage tier, and you can skip it to conserve tokens. Absolute accuracy values will differ when you re-run on current models.